A developer who wants to know what an MCP server can do beyond the three core primitives has seven features to consider: the `instructions` string, sampling, roots, logging, progress, cancellation and completion. Most can be left out, and a few count as near-free wins. That assessment comes from `server-capabilities.md`, the reference file that describes all seven. It ships with the `build-mcp-server` skill of the `mcp-server-dev` plugin, which is kept in the anthropics/claude-plugins-official repository on GitHub.